Filling in the config for her first Claude Tag gateway, a freelance developer reaches a field asking who the tokens are meant for. She considers typing her API's full URL, with its port number and path.

That would be wrong. A Claude Tag gateway's audience value is its public address: `https://` plus the host name in lowercase, on the standard port, with no path, query string or trailing slash. An example is `https://gateway.example.com`. It is the exact value that every token's `aud` claim will carry, and the console accepts nothing else when the gateway is connected.

In anthropics/claude-tag-wif-gateway-sample the value goes in `config.yaml` under `audience`, and the gateway rejects tokens whose audience doesn't match. She should put the bare lowercase address there and register the same address in the console.